**Starting over in Claude Code without losing project knowledge**

A developer may hesitate to drop a long chat for fear that Claude Code will forget how the project works. Lasting context is not the chat history's job, though. It belongs in `CLAUDE.md`, the markdown briefing file that describes how the team does things, and that file remains in effect after the conversation is reset. To begin fresh and still keep this project memory, type `/clear`.